Getting a tool called at the right moments is partly a writing task. Recent Claude Opus models call tools more conservatively, and stating when a tool applies gives a measurable lift in how often they call it in cases that warrant it (the should-call rate). In the Claude API, those trigger conditions go in the tool's `description` field, the text that Claude relies on when choosing whether to use a tool.

```json
"description": "Call this when the user asks about current prices or recent events"
```

A description limited to what the tool does omits this guidance.